**Public and private projects in Claude**

Members of Claude Team and Enterprise plans can decide who in their organization sees a project. These visibility and sharing features depend on two organization settings, public projects and project sharing, and an admin can switch off either one. They also cover classic projects only. Projects created in the new version of projects (beta) belong privately to the user who made them and cannot be shared.

At creation, a classic project gets one of two initial visibility options. *Public* means that everyone in the organization can view and use it. *Private* means that only invited members can.

A public project is discoverable. Any member of the organization can browse or search the Organization tab in the Projects section, find the project there and start a chat in it. Public visibility does not extend to conversations: the chats you hold inside a public project remain inaccessible to colleagues until you share them manually.

A private project, labeled "Only people invited", starts with exactly one user who has access, its creator. Its chats, project knowledge and artifacts are closed to other members unless they are explicitly invited.

The first choice is not permanent. The creator of a project can change it at any time by opening the project and clicking "Share" to the right of the project name. The setting under General access shows the current state. Changing it from "Everyone at [your organization]" to "Only people invited" makes a public project private, and the opposite selection opens a private project to the whole organization.